The Docfarm plugin in the Claude marketplace provides four tools for collaborating on hosted documents:

```
invite_collaborator
list_shared_with_me
read_shared_doc
propose_edit
```

Its tool list also contains two further tools, `draft_followup` and `whats_possible`. Docfarm's listing says teammates are invited via email to view, comment or edit from any AI agent they use.